A dynamic workflow in Claude Managed Agents, a beta feature announced on October 9, 2026, begins with a program that the agent itself writes. That program sends many agents out in phases. It then merges what those agents bring back. This is how a single agent takes on a large job that comes in many pieces.